**Q: I understand `paths` and `verdict`. Reading another team's Claude Approvals policy, I also see `advisory`, `reuse`, `findings`, and `use` on rules. What are those for?**

A: These are four more keys that a rule in `.claude/approvals.yml` can carry:

- `advisory` is a list of classifiers to run without making a rule depend on their answers.
- `reuse` is a condition or a map. It sets which earlier approvals and classifier answers still count after a push that changes the diff.
- `findings` is a map that sets who may close a classifier's finding.
- `use` is a list of `"@name"` items. Each names a local, a reusable value from the top-level `locals` map, and its keys are copied into the rule.

A rule can go without a `verdict` if it has `advisory` or `findings`, since it needs at least one of those three keys.